**Q: We set `X-Team` in `default_headers` and `x-team` in `extra_headers` so that both values get sent. Will that trick hold on `anthropic` 1.x?**

It won't. The `anthropic` Python SDK 1.x matches header names case-insensitively when it merges `default_headers`, `extra_headers`, `with_options(default_headers=...)` and `ANTHROPIC_CUSTOM_HEADERS`. A later entry replaces an earlier header of the same name whatever its casing, even one that the SDK sets itself, and `omit` removes headers the same way. To deliver both values, send a single comma-joined value:

```python
extra_headers={"X-Team": "search,billing"}
```

Check the value types too. A `bytes` header value now raises, so convert it with `.decode()` first:

```python
extra_headers={"X-Team": team_bytes.decode()}
```

Apart from these two cases, header code usually needs no edits.